# Troubleshooting: A Rust Managed Agents Run Ends With No Explanation

**What you see.** A program that streams a Claude Managed Agents session (beta) with the Rust SDK exits with little output, and the log does not show how the session ended. Check the following causes. In the code, `Event` is `BetaManagedAgentsStreamSessionEvents` and `Block` is `BetaManagedAgentsAgentMessageContentBlock`.

**The loop quits at the first error event.** `SessionError` is something to log, not an exit condition. Should the session give up, it says so afterwards with `SessionStatusIdle` or `SessionStatusTerminated`, and a client that has already left misses that event.

**Every idle event is treated as the end.** Inspect `idle.stop_reason.kind()`. When it is `"requires_action"`, continue reading. Break for the other idle reasons and for `SessionStatusTerminated`.

**The early-stop cause is discarded.** An idle event has an optional `stop_details`, set when the session stopped early. Its `kind()` names the cause, for instance a refusal.

**The agent's words are never printed.** Text is not a field on the event itself. It sits in the `Text` blocks of `message.content` on `AgentMessage`.

These match arms address all four causes:

```rust
Event::AgentMessage(message) => {
    for block in message.content {
        if let Block::Text(block) = block {
            println!("{}", block.text);
        }
    }
}
Event::SessionError(event) => eprintln!("Session error: {:?}", event.error),
Event::SessionStatusIdle(idle) => {
    if let Some(details) = &idle.stop_details {
        eprintln!("Stopped early: {}", details.kind());
    }
    if idle.stop_reason.kind() != "requires_action" {
        println!("Stopped: {}", idle.stop_reason.kind());
        break;
    }
}
Event::SessionStatusTerminated(_) => break,
```

One more possibility is the connection: the stream can end, or `try_next()` can fail, before the turn is over. Reopen it, read the history with `events.list(&session.id).auto_pager()`, and skip event IDs already handled.